**Finding "Domain memberships" in Claude**

"Domain memberships" in Claude opens information about an organization's verified domains and how they are used across Claude organizations. To reach it:

1. Go to the Organization and access section at claude.ai/admin-settings/organization.
2. Click "Domain memberships" in the Domains section.
3. Review the information, or download the details in CSV or JSON format.

Claude Console offers the same button under a different section, named Identity and access.